A task pane reporting that Claude is unavailable, and an attachment that does not upload, are the results to look for after blocking a Microsoft Purview label. To produce them, label a Word, Excel, or PowerPoint file with a blocked label that adds no encryption, and have another account send an email carrying a blocked label. Give the labels a few minutes, and give a list change 15 minutes. Then open the file, select the email, and try attaching the file in a different document. This check confirms that sensitivity label blocking, an Enterprise plan feature of the Claude Office add-ins, is working.